The `pending` count in a self-hosted Claude Managed Agents environment's queue statistics (beta) covers work items that a worker has claimed but has not yet acknowledged. C# and Go name it `Pending`. Normal operation keeps it near zero, since the worker helpers acknowledge every item before they process it. A value that remains above zero over time points to a worker that stalled between the claim and the acknowledgment, so that sustained condition is the one to alert on.